Six skills cover startup problems on AWS in one Claude plugin. `agentcore-patterns` concerns agents whose output carries weight in others' work, `cost-regression-check` concerns infrastructure changes under a fixed bill ceiling, and `hcls-stack-check` reads an account's resource inventory. `multi-tenant-isolation` handles SaaS tenant separation, while `self-hosted-llm-batch-inference` and `self-hosted-llm-serving` address offline and online use of self-hosted models. Together they make up the AWS Startups Solution Architecture plugin in the Claude marketplace.